**Q: MCP tool with zero arguments. What goes in the schema?**

Give it an `inputSchema` of type `object` and set `additionalProperties` to `false`. The `inputSchema` is the JSON Schema that describes a tool's arguments, and this version of it lists no properties and disallows extra ones, so only an empty object matches. The Model Context Protocol (MCP) specification, version 2026-07-28, illustrates the no-parameter case with a tool that reports the server's clock:

```json
{
  "name": "get_current_time",
  "description": "Returns the current server time",
  "inputSchema": {
    "type": "object",
    "additionalProperties": false
  }
}
```

The tool keeps its `name` and `description`, and the schema has no `properties` or `required` entries because there is nothing for the caller to supply.